The portfolio-rebalance-review skill in Anthropic's Claude for Financial Advisors plugin skips Step 2b (Portfolio Analytics) entirely when the portfolio analytics platform is not connected, and the rest of the review carries on unaffected. No figure is marked "pending" on account of the skipped step. Claude is also told not to work out any volatility, stress, scenario or risk-driver figure itself, whether from assumed sensitivities, asset-class rules of thumb or the holdings. A figure that another connected system returns itself may be quoted, attributed to that system and paired with its reference.